**My update to a Bedrock Managed Agents session changes the title and the budget. It fails with a 400 that mentions `budget`, even when I send null, and retrying hasn't helped. Did the title at least save?**

No, nothing was saved. If the service doesn't support the `budget` field, the beta Update Session endpoint on Amazon Bedrock (`POST /anthropic/v1/sessions/{session_id}`) rejects the request with a 400 error naming `budget`, even when the value is `null`. Repeating the same request won't change the result. To apply your other edits, drop `budget` from the body entirely and send it again; the session's budget then stays as it was. For a title change, the resent body would be:

```json
{
  "title": "Claim 2291"
}
```